**I've run coverage initiations for years, and I'd expect the company research and the financial model not to depend on each other. Does the initiating-coverage skill treat them that way?**

Yes. In the initiating-coverage skill from Anthropic's financial-services GitHub repository, Task 1 (company research) can run anytime with no dependencies, and Task 2 (financial modeling) can run anytime because it needs only historical data. The skill states that Tasks 1 and 2 can run in parallel. Dependencies begin after that point. Task 3 (valuation analysis) requires Task 2, Task 4 (chart generation) requires Tasks 2 and 3, and Task 5 (report assembly) requires Tasks 1, 2, 3 and 4. Company research is therefore a required input only for the final report.